When a team's conventions evolve, a new development pattern emerges or an architectural decision changes, Anthropic advises that the pull request also update the context file that Claude Code reads at the start of a conversation. That file is CLAUDE.md, and edits to it should be handled as rigorously as updates to documentation. Anthropic lists this among its best practices for using the files at scale in the guide "Scaling agentic coding across your organization."